NetSuite, Microsoft 365 and Google Drive are the connectors that Claude Cowork can use for an intercompany reconciliation. NetSuite pulls general ledger (GL) detail and intercompany subledgers directly from the system of record. Microsoft 365 builds the reconciliation workbook in Excel with working formulas, tie-outs and a journal entry (JE) upload tab. Google Drive is optional and reads the foreign exchange (FX) rate sheet and prior-period reconciliation from the shared close folder.